If an organization's Claude usage pauses because its prepaid credits are used up, it is on self-serve Enterprise, where credits are paid for ahead of use. If it instead receives a bill each month for consumption that has already occurred, it has a sales-assisted Claude Enterprise contract, which bills monthly in arrears. Knowing which arrangement applies tells an admin whether consumption is paid before or after it happens.